Approval and execution of a custom tool belong to different pieces of code once a TypeScript client delegates tool calls to the SDK in Claude Managed Agents (beta). Take a `run_tests` call that arrives with `evaluated_permission` equal to `"ask"`. The developer's event loop sends the confirmation, using the same branch that already serves `agent.tool_use` and `agent.mcp_tool_use`. It should not go on to run the tests itself, since execution is the job of `client.beta.sessions.events.toolRunner`, the session tool runner. The event type to add to that shared branch is `agent.custom_tool_use`.